The `client.messages.batches` namespace of the Anthropic Python SDK holds five methods for Message Batches, the groups of Messages API requests that Claude processes asynchronously. `create(requests=...)` submits a batch. `retrieve(id)` checks its status. `results(id)` iterates over its outputs. `cancel(id)` cancels it. `list()` enumerates batches. Three of the five, `retrieve`, `results` and `cancel`, take the batch ID, available as `.id` on the object that `create` returns.

```python
batch = client.messages.batches.create(requests=requests)
batch = client.messages.batches.retrieve(batch.id)
print(batch.processing_status)
```